**Q: We're on Claude for Enterprise. How do I keep developers from using Claude Code with a claude.ai account outside our company's org?**

Set two keys in Claude Code's managed settings: `forceLoginMethod` and `forceLoginOrgUUID`. Setting `forceLoginMethod` to `"claudeai"` directs developers to claude.ai sign-in. `forceLoginOrgUUID` takes your organization ID, which Claude for Teams and Claude for Enterprise organizations can find at claude.ai/admin-settings/organization.

```json
{
  "forceLoginMethod": "claudeai",
  "forceLoginOrgUUID": ["xxxxxxxx-xxxx-xxxx-xxxx-xxxxxxxxxxxx"]
}
```

With this in place, a claude.ai login to any other organization produces an error. Deploy the keys through your device management tooling. Be aware that `claude setup-token` and `/install-github-app` enforce only `forceLoginMethod`, so they can still mint a token in a different organization.